`served_version_id` can be set by hand for a rare case in the Claude Enterprise Plugins API: an upload to an unpinned plugin that was stored but not served. This can occur while a version saved in claude.ai is waiting for its scan. The update pins the plugin too, so later uploads are no longer served automatically. In the Anthropic Python SDK:

```python
plugin = client.organization.plugins.update(
    "plugin_01Hq3vX8kZcN2mB7pR4tY9wL",
    served_version_id="pluginver_01Jd5sK2nQ8wE4rT6yU1iO3p",
)
```